An HR director is preparing a budget pitch for a company-wide AI assistant. Her CFO's objection is that most licenses will sit idle, especially among people who just joined, and she needs a real adoption figure from another company.

Anthropic's case study on Cyera, a cybersecurity company, gives one. It reports that weekly active usage of Claude Enterprise reached 88% across roughly 1,500 employees, and that the figure includes Cyera's newest hires. Steve Klementowski, Cyera's VP of AI, offered an example of a newcomer at work: "We had someone three weeks into the job respond to a 60-page RFP using Claude to give it an initial pass." An RFP is a request for proposal. Claude's part was the first pass; the case study says Cyera's workflows have a person review before anything ships.